# Four broken Ruby snippets for the Claude API, with corrections

Each item shows a slip that is easy to make with the Anthropic Ruby SDK.

**Slip 1: the underscore is missing.**

```ruby
system: [{ type: "text", text: long_system_prompt }]
```

The SDK spells this argument `system_:`, a choice that keeps it from shadowing Ruby's `Kernel#system`. The array of plain hashes is fine as written, because the `OrHash` type alias lets hashes stand in for text blocks.

**Slip 2: the cache marker is on the first of two blocks.** To cache a system prompt, put `cache_control` on the last block of the array:

```ruby
client.messages.create(
  model: :"claude-opus-5-6",
  max_tokens: 16000,
  system_: [
    { type: "text", text: house_style },
    { type: "text", text: product_manual, cache_control: { type: "ephemeral" } }
  ],
  messages: [{ role: "user", content: "Summarize the key points" }]
)
```

A developer who would rather not position the marker by hand can pass `cache_control:` at the top level of `messages.create`, which attaches it to the last cacheable block automatically.

**Slip 3: a beta name on the regular method.**

```ruby
client.messages.create(..., betas: ["task-budgets-2026-03-13"])
```

Only `client.beta` methods accept `betas:`. The call has to become `client.beta.messages.create`.

**Slip 4: the error type is compared with a string.**

```ruby
rescue Anthropic::Errors::APIStatusError => e
  retry_later if e.type == "rate_limit_error"
```

The class and field are right, since `APIStatusError` offers `.type` so that programs can tell errors apart. The values are Symbols, though, so the comparison should read `e.type == :rate_limit_error`. Another value you may see is `:overloaded_error`.